Should the credential used during installation be kept "just in case"? A developer at a solar-panel installer is inclined to hold on to it, now that Claude Enterprise talks to the company's job-dispatch MCP server.

The credential is the setup token of an MCP tunnel, and it should be revoked as soon as setup passes. With the **Setup token** option, the stack's setup component uses it to add a certificate authority (CA) to the tunnel through the tunnel certificate API, which is in beta. A running install doesn't need the token. Leaving it alive carries a risk: until it's revoked or expires, whoever holds it can add or revoke a CA on the tunnel.

Revocation happens in claude.ai. The developer asks an Owner (Owner or Primary Owner) to revoke the token under **Setup tokens** on the tunnel's page.